Every Friday, an editor at a crossword app wants to see which clue-writing batches exist and which word-list files were uploaded. So far a developer has been pasting screenshots into chat, because he doesn't want the editor starting or changing jobs by accident.

The app runs on Claude Models on Google Cloud (Anthropic managed), which has a predefined Google Cloud IAM role for looking without touching. `roles/claude.viewer`, displayed as Claude Viewer, carries every `get` and `list` permission on workspace resources, which are things like files, skills and batches. It is read-only, so sending messages or changing a resource isn't part of it. The developer grants it on the project:

```bash
gcloud projects add-iam-policy-binding my-project-id \
  --member="user:editor@example.com" \
  --role="roles/claude.viewer"
```

This role doesn't open the Claude Console. Among the three predefined roles, only `roles/claude.admin` does.